**`ORCHESTRATOR_PROMPT` in the Claude Cookbook**

`ORCHESTRATOR_PROMPT` is the planning template in the Claude Cookbook's Python orchestrator-workers recipe. It asks for 2-3 distinct approaches, inserts the request at `{task}`, and requests an `<analysis>` block and a `<tasks>` block whose `<task>` entries each hold a `<type>` and a `<description>`.

```python
ORCHESTRATOR_PROMPT = """
Analyze this task and break it down into 2-3 distinct approaches:
Task: {task}
Return your response in this format:
<analysis>
Explain your understanding of the task and which variations would be valuable.
Focus on how each approach serves different aspects of the task.
</analysis>
<tasks>
<task>
<type>formal</type>
<description>Write a precise, technical version that emphasizes specifications</description>
</task>
<task>
<type>conversational</type>
<description>Write an engaging, friendly version that connects with readers</description>
</task>
</tasks>
"""
```